**Q: Which release of Anthropic's Python library first worked with Google Vertex?**

That was version 0.11.0 of the Anthropic Python SDK (anthropic-sdk-python), which came out on 2024-01-23 and added support for Google Vertex. Releases up to 0.10.0 came before that feature. Vertex support landed about a week ahead of the Bedrock SDK, which was included in the package in 0.14.0 on 2024-01-31. For anyone tracing the history further, the SDK's 0.21.0 release on 2024-03-19 later reported that the Vertex API was no longer in private beta, so 0.11.0 dates from before that change.